Every few months the procedures at Wen's manufacturing plant change, and the diagrams on the shared drive fall behind. As the quality manager, Wen finds herself re-uploading the same documents to Claude and re-explaining the plant's charting rules each time she needs a fresh version.

A dedicated Claude Project for process mapping addresses this. The setup has two steps. First, Wen sets up a Project used for process mapping work. Second, she uploads her process documents and her flowchart standards to Project Knowledge, where that Project's reference material is kept. Working inside the Project, Claude maintains context on her existing diagrams and conventions. The plant's flowcharts can then be treated as living documentation that evolves with the organization rather than as static snapshots of how things worked on the day they were drawn.